**How does keyword-tracking in the AppFollow AI Toolkit plugin for Claude know whether my rankings have moved?**

It works from a baseline. The first run of the keyword-tracking skill is a full review that records where the app's tracked keywords rank. Later check-ins take two keyword-list reads each and compare the results against the skill's own tracking log. With the /keyword-tracking command, weekly check-ins tell you what moved, and you can add or remove tracked keywords. The command works for an app, a collection or a chosen subset.